Pattern 35, "Count quantifiers before diagonalizing", in the math-olympiad plugin's verifier_patterns.md is illustrated with the goal "Find an x not computed by any small circuit". Verifying that "no small circuit computes x" is a ∀ statement ranging over circuits. As a result the diagonalizer sits in Σ₂ and not in NP. The file adds that this is the reason Kannan's result gives Σ₂ᴾ ⊄ SIZE rather than NP ⊄ SIZE.